**What were the numbers in Anthropic's latency cookbook actually measured on? Which models?**

"Latency Optimization on the Claude API", published in the Claude Cookbook on November 2, 2026, tests each latency lever (a technique such as prompt caching or effort tuning) on a desk agent for a fictional insurer. The set has 154 tasks, and each one offers the same eight simulated tools: five look things up and three record the answer that gets graded. Tasks are letters, quotes or fraud pre-screens.

Measurements come in two forms. Live demo cells can be rerun, and a recorded sweep runs those tasks under 33 configurations of Claude Opus 5.5, Claude Sonnet 5.5 and Claude Haiku 5.5. Running the whole notebook costs about $20 in API credits, and results may not replicate because latency changes with service conditions.